There are two routes for giving Claude corrected tool text mid-conversation on the Claude API without invalidating preserved thinking, the replay of earlier `thinking` blocks that verifies only over unchanged history. One route offers the revised text under a fresh tool name, and it is the only choice by default, because nothing append-only conveys a change to an existing name. The other keeps the name and appends a `tool_addition` holding the replacement definition; it requires the `inline-tools-2026-09-15` beta.